**Half my department uses Claude inside Excel and Outlook now. If Claude drafts an email or writes a formula there, can our monitoring platform see it?**

Yes, on Claude Enterprise, with the caveat that this coverage is in beta. The Claude Compliance API, which feeds Claude data to security and compliance platforms, gives access to session content from the Claude for Microsoft 365 add-ins: Excel, Word, PowerPoint and Outlook. That content includes prompts and responses, plus drafted emails, formulas and document text from the add-ins. The same beta also covers session content from Claude Science, where prompts and responses are included. Your Outlook draft and your Excel formula both fall within the listed content types.